**Q: So the client-report skill from Anthropic produces only a PDF, and there's no version I can edit?**

That's mistaken, because an editable format is included. The output step of the client-report skill, found in the meeting-prep-agent plugin of the anthropics/financial-services repository, lists three deliverables. One is a PDF report of 8-12 pages carrying the firm's branding. Another is a Word document, provided for customization. The third is an Excel data appendix, which is the only one of the three marked optional. Firm branding, which the skill defines as logo, colors and disclaimers, is set in the workflow's first step.